**Where should I look for the finished report after running `/competitive-analysis` in the research-agent demo, and what will it be called?**

Look in `files/reports/`. The `/competitive-analysis` slash command in the research-agent demo (Anthropic's anthropics/claude-agent-sdk-demos repository) tells the agent to save its report to that directory with clear naming, and it offers this example pattern:

```
competitive_analysis_[company]_[date].txt
```

Here `[company]` and `[date]` are placeholders for the company analyzed and the date. The prompt introduces the pattern with "e.g.", so it is an example of a clear name and not a required format. The instruction is the last line of `research-agent/.claude/commands/competitive-analysis.md`.